**Q: Every month-end I repeat the same steps from memory, and I'd love to capture them so the procedure is written down. How would the Operations plugin handle that?**

Invoke `/runbook`. In the Operations plugin from Anthropic's anthropics/knowledge-work-plugins repository, this command creates or updates an operational runbook, meaning step-by-step procedures for recurring tasks.

The plugin's README uses a month-end example:

```
/runbook monthly close process
```

You walk Claude through the process once, and it documents what you described as a repeatable runbook with checklists, troubleshooting and escalation paths. The same command can update an existing runbook as well as create a new one.